Before signing a three-year deal with a chain of veterinary clinics, the maker of an appointment-notes tool wants each clinic group to pay Anthropic directly for its Claude usage, and sales would like to promise that the setup will never change.

Linked billing on Claude Platform handles the payment side: a customer links its organization to your app, and Anthropic charges that organization for the requests you bill to it. The promise is the problem. Linked billing apps belong to Claude Platform OAuth, which is a Beta Service. That means prerelease software, provided under your agreement with Anthropic (such as the Commercial Terms of Service) and the Service Specific Terms. During the beta, endpoints, parameters and behavior can change, and the service might not be suitable for production use. The contract should leave room for the integration to be reworked.